**`propagation`: headers off, spans still on**

`propagation` governs the trace context and baggage headers, such as `traceparent`, that the Anthropic SDK attaches to its requests. It defaults to on. Turn it off in code or with `ANTHROPIC_OPEN_TELEMETRY_PROPAGATION=false`, for instance when your HTTP client instrumentation is already sending those headers. The SDK goes on emitting OpenTelemetry spans after the change. Go names the option `option.WithOpenTelemetryPropagation()` and Rust names it `OpenTelemetry::propagation()`. C# is the one Anthropic SDK where the option isn't available.